**Adding or removing tools for a self-hosted managed agent (Python)**

A managed agent in a self-hosted environment may need one extra tool, or may need to go without a shell. No special API is involved in the Anthropic Python SDK, because the six standard tools, `bash`, `read`, `write`, `edit`, `glob` and `grep`, arrive as a normal Python list of `BetaAsyncFunctionTool` objects. Unpack it beside your own `@beta_async_tool` function, or drop entries by `name`:

```python
from anthropic.lib.tools.agent_toolset import beta_agent_toolset_20260401

with_deploy = [*beta_agent_toolset_20260401(env), deploy]  # deploy: your @beta_async_tool
without_bash = [t for t in beta_agent_toolset_20260401(env) if t.name != "bash"]
```

The list comes from `beta_agent_toolset_20260401(env)`, where `env` is an `AgentToolContext` from the same module, `anthropic.lib.tools.agent_toolset`.